Priya builds a customer-support chatbot at a small travel company. Her team keeps its traces, prompts and evaluations on an open-source platform, and she does her coding in Claude Code. She wants to know whether Claude can work with that platform while she codes.

The platform is Langfuse, the open-source LLM (large language model) engineering platform for tracing, prompt management and evaluation. The Claude plugin marketplace on claude.com lists a Langfuse plugin that provides skills for working with Langfuse directly from Claude Code. Once the plugin is installed, Priya asks Claude for a Langfuse task in plain language, such as "Set up Langfuse tracing in my project", and stays in Claude Code while she works with the platform.